Two of the four build paths in Anthropic's `mcp-server-dev` plugin are scaffolded inline: a remote streamable-HTTP server, and a local stdio prototype that comes with a note on upgrading to MCPB. The other two are handed off, with an MCP app going to `build-mcp-app` and an MCPB package going to `build-mcpb`. The skill that recommends one of the four and either scaffolds or hands off is `build-mcp-server`.